**Four programmatic `tool_use` blocks pending. Four user messages, or one?**

One. When code that Claude runs under programmatic tool calling (Claude API, code execution tool `code_execution_20260120` or later) pauses with multiple calls outstanding, your reply is a single user message containing a `tool_result` for each pending call. Two are shown here:

```json
{
  "role": "user",
  "content": [
    {"type": "tool_result", "tool_use_id": "toolu_abc123", "content": "..."},
    {"type": "tool_result", "tool_use_id": "toolu_def456", "content": "..."}
  ]
}
```

That message may contain `tool_result` blocks and nothing else, so leave out text and any other content type. Timing matters too: a pending call times out after about 4 minutes, counted from when Claude's code made it, and raises a `TimeoutError` inside the code.